**Claude was generating a big block of code as a tool argument, and the streamed JSON stops with no closing quote or brace. What should I look at first?**

Look at the stop reason of the response. A streamed Claude Messages API response can end with the stop reason `max_tokens` midway through a tool parameter, which means the output limit was reached and the tool input is incomplete.

If that is the cause, your application has two options. It can retry the request with a higher `max_tokens`, giving Claude room to finish the parameter, or it can repair the partial input it has accumulated. Keep the JSON parse guarded in either case. With fine-grained tool streaming (`eager_input_streaming`), the server does not validate fragments, so the string can be invalid JSON.